**Retrieving or updating an API connector's private key**

When an integration needs to update the private key of an API connector, the Zoom Conference Room Connector API offers a PATCH operation with the ID `UpdateAPIConnectorPrivateKey`. Fetching the key is a GET operation, whose ID is spelled `GetanAPIConnector'sprivatekey`. The Zoom plugin for Claude, in Anthropic's knowledge-work-plugins repository, lists both under the Api Connector tag of its `crc.md` reference, and both use one path: `/crc/api_connectors/{connectorId}/private_key`.